# How to import existing External Storage into Terraform

These steps bring External Storage that already exists under the `anthropic_beta_external_storage` resource of the Anthropic Terraform provider, which is in public beta. External Storage is a bucket in your own cloud account where Anthropic writes inference data from attached workspaces. The resource needs an organization-level credential.

**1. Find the ID.** An External Storage ID starts with `estrg_`. The exception is storage reached through Claude Platform on AWS whose `provider_config.type` is `aws`, which uses its bucket ARN as its ID.

**2. Describe the bucket.** `provider_config` is the resource's required attribute. For Google Cloud Storage, fill in its `gcp` block, whose strings `bucket_name`, `project_number` and `region` are each optional in the schema. For `project_number`, look up the number of the Google Cloud project holding the bucket, and do not enter the project ID.

```terraform
resource "anthropic_beta_external_storage" "example_beta_external_storage" {
  provider_config = {
    gcp = {
      bucket_name    = "acme-data-01"
      project_number = "<project_number>"
      region         = "us-east5"
    }
  }
}
```

**3. Run `terraform import`**, giving the resource address and then the storage's ID:

```shell
terraform import anthropic_beta_external_storage.example_beta_external_storage '<external_storage_id>'
```

Terraform doesn't activate storage that it imports. A create, by contrast, does activate it, and activation is when Anthropic checks the bucket.

**4. Inspect `status`.** You read this attribute but cannot set it. Its nested blocks are `pending_configuration`, `available`, `active` and `draining`. To learn when the bucket's latest recorded check ran, read `last_checked_at`, an RFC 3339 string present under `status.active`, `status.available` and `status.draining`.